A team with separate staging and production workspaces can cover both using one key from its own key management service. The unit of protection is the workspace, and several workspaces may rely on the same key. That is how customer-managed encryption keys (CMEK) are scoped on Claude Platform, on Claude Platform on AWS, and on Claude Models on Google Cloud (Anthropic managed). Check your particular product as well, since which data the key protects depends on it.